**`CLAUDE_CODE_EXPERIMENTAL_MCP_EVENTS`**

`CLAUDE_CODE_EXPERIMENTAL_MCP_EVENTS` is a Claude Code environment variable that turns on MCP events when it is set to `1`. It requires Claude Code v2.1.345 or later. Claude Code ignores the variable in project and local settings, so an entry in either of those has no effect. The lines below set it in the shell before launch.

```bash
export CLAUDE_CODE_EXPERIMENTAL_MCP_EVENTS=1
claude
```